**Q: I'm moving from Bedrock to Claude Platform on AWS. What ARN or `anthropic.`-prefixed name do I put in the `model` field?**

Neither one. Claude Platform on AWS, the offering that Anthropic operates and that you access and pay for through your AWS account, names its models exactly as the first-party Claude API does. Bedrock-style ARNs and the `anthropic.` prefix don't exist there. To call Claude Opus 5.6, set `model` to `claude-opus-5-6`, and for Claude Sonnet 5.6 use `claude-sonnet-5-6`. If your code already talks to the first-party Claude API, its model strings carry over unchanged. If it comes from Bedrock and contains ARNs or prefixed names, replace them with the plain IDs.